**The `program` and `args` fields in `.claude/launch.json`**

`program` is a field of a preview server entry in `.claude/launch.json`, the configuration file used by the Code tab in Claude Desktop. It names a standalone script to run directly with `node`, so `"program": "server.js"` runs `node server.js`. Use it instead of `runtimeExecutable`, which is meant for starting a server through a package manager. The companion field `args` passes additional flags to the script and is only used when `program` is set.

```json
{
  "version": "0.0.1",
  "configurations": [
    {
      "name": "server",
      "program": "server.js",
      "args": ["--verbose"],
      "port": 4000
    }
  ]
}
```